**Briefing: How NDWA Chose a Model for Ask Aya**

**Subject.** The National Domestic Workers Alliance (NDWA) built Ask Aya, a support tool for domestic workers, on Claude. Anthropic's case study describes what the team weighed.

**Opening.** Chief Strategy and Impact Officer Alistair Stephenson said Anthropic's public emphasis on safety was "our entryway into the conversation."

**Deciding factor.** Privacy settled the choice. The workforce includes vulnerable communities, so the security of user data was the first thing the team evaluated.

**Privacy measures.** The design included a zero-data retention agreement with Anthropic. NDWA also built systems that anonymize and aggregate conversations, which lets it track themes while respecting users' privacy. President and co-founder Ai-jen Poo saw the tradeoff as obvious, calling worker organizations "one of the last institutions that working people actually do trust."

**Other criteria.** The team evaluated each candidate model provider continuously on three further points:
- accuracy
- a tone that sounds like NDWA's own organizers
- cultural fluency across English and Spanish

**Architecture.** Ask Aya routes queries, evaluations, and monitoring across Claude Opus, Sonnet, and Haiku, depending on the complexity of the question. This keeps the architecture model-agnostic while managing cost.

**Hardest part.** The case study calls the tool's behavior in high-stakes moments the hardest evaluation work. NDWA's team built guardrails so that Ask Aya does not stray into the unauthorized practice of law or sensitive immigration questions. In those cases it refers workers to attorneys, local affiliates, or NDWA's fully staffed worker experience team.